Swap curve analysis in the partner-built LSEG plugin for Claude draws on market data tools and on a skill. Knowledge of how to analyze a curve and construct a trade sits in the swap-curve-strategy skill. The data comes from LSEG's swap pricing tool `ir_swap`, its interest rate curve tool `interest_rate_curve` and its inflation curve tool `inflation_curve`. The command in anthropics/financial-services that calls these three tools and refers to that skill is `/analyze-swap-curve`.